After a weekend move, a continuous-improvement lead has swapped two presses and updated the plant drawing. She wonders whether Monday's production report will pick up the new arrangement without further work. It will not. The floor view in Claude for Manufacturing's daily-production-report skill, a schematic of the plant floor with each machine's numbers in place, does not automatically re-read a changed drawing. A changed floor needs a new setup turn, the attended step in which Claude reads the drawing and shows the proposed layout. The `Layout version` value goes up by 1, and the layout is confirmed again. The skill's two-turn rule still holds: the first turn shows the proposal and asks, and the second turn saves it. Her yes covers only the matches that were shown. A layout with no `Layout version` line counts as version 1, so its replacement would be version 2.